A scheduled agent that posts a weekday brief to Slack has to be told who its reader is, which channels and repositories to read, and where to post. Anthropic's daily-brief quickstart for Claude Managed Agents supplies a template that holds those settings, and every Slack ID, channel name, GitHub login and repository in it is a stand-in, not a real value. That template is `preferences.example.md`, kept in `managed-agents/daily-brief` of the anthropics/claude-quickstarts repository.